**Q: Beginner question: I can see sessions from scheduled runs in the Compliance API, but how do I fetch the task itself? Do I need a different scope?**

A different scope won't help, because the endpoint doesn't exist. The Compliance API has nothing for listing scheduled tasks, retrieving a single task, or deleting one. What it exposes to Claude Enterprise organizations is the sessions: the remote session list returns cloud runs of Cowork scheduled tasks, using a Compliance Access Key with the `read:compliance_user_data` scope, while most runs of Claude Code cloud scheduled tasks are left out. The session endpoints are read-only, so sessions can't be deleted through them. The Activity Feed doesn't fill the gap, since it doesn't record a user creating, editing, or deleting a task.